One helper function can build citable `document` blocks for uploaded PDFs and uploaded plain text files alike, since the Claude API uses an identical `source` shape for the two. All the helper needs is the `id` returned when the file was uploaded through the Files API. That identifier is passed as `file_id` in a `source` whose type is `"file"`.

```python
def citable_upload(file_id):
    return {
        "type": "document",
        "source": {"type": "file", "file_id": file_id},
        "citations": {"enabled": True},
    }
```